**Q: I wrote a custom subagent for Claude Code, but how does Claude know when to actually use it? I was going to write a really long, thorough description so it can't miss.**

Claude decides when to delegate by reading each subagent's description, so that field matters, but aim for clear and short instead of long. Descriptions take up context, so extra words have a cost.

A good one says what the subagent does and when it applies, as in this frontmatter line:

```markdown
description: Scans files and suggests improvements for readability, performance, and best practices. Use after writing or modifying code.
```

Put the thorough instructions in the subagent's system prompt, which loads only when that subagent runs.